Data retention is the page (platform.claude.com/data-controls/retention) that holds two controls for Anthropic Human Review, Anthropic's team review of automated safety findings. An Organization Admin uses it to configure review for an individual workspace, and a change can take up to 2 hours to apply. The page is also where a workspace policy is set, which enforces Anthropic Human Review settings across the organization's new workspaces.